VARIABLE is the label that the algorithmic-art skill in anthropics/skills gives to the parts of its HTML artifact that Claude customizes for each artwork. It covers the entire p5.js algorithm (setup, draw and classes), the parameters object that defines what the art needs, the sidebar's Parameters section and the optional Colors section. Within the Parameters section, the number of controls, the parameter names, the min/max/step values for sliders and the control types, such as sliders or inputs, all change from piece to piece.